**Q: How many questions will `/claude-api latency-optimize` throw at me in its first reply? I dread setup wizards.**

Few. It asks about restrictions (the cost limit, allowed quality drop, latency metric and percentile), and apart from those, the first reply holds either no decision for you or one. The count is of things you must decide, not of numbered items. That single decision covers only what your request and your repository leave open, such as which workload you mean. It also comes last, after the findings, so you read what the workflow discovered about your Claude API code before you're asked to choose anything.